**Q: I've written plenty of C++ against SDK callbacks. For the Zoom Video SDK on Windows, I believe `onUserJoin` and `onUserVideoStatusChanged` take the same user list but different helper types. Correct?**

Correct, going by the Windows video-rendering example in the Zoom plugin for Claude (Anthropic's knowledge-work-plugins repository). `onUserJoin` receives an `IZoomVideoSDKUserHelper*`, while `onUserVideoStatusChanged` receives an `IZoomVideoSDKVideoHelper*`. Each also gets an `IVideoSDKVector<IZoomVideoSDKUser*>*` user list as its second parameter:

```cpp
void onUserJoin(IZoomVideoSDKUserHelper* helper,
                IVideoSDKVector<IZoomVideoSDKUser*>* userList) override

void onUserVideoStatusChanged(IZoomVideoSDKVideoHelper* helper,
                              IVideoSDKVector<IZoomVideoSDKUser*>* userList) override
```

The example iterates over the list the same way in both callbacks, using `GetCount()` and `GetItem(i)`. It recommends subscribing to remote video only in `onUserVideoStatusChanged`, since video may not be ready in `onUserJoin`.